**Q: Beginner question: if Claude's reply doesn't fit the JSON schema I supplied, will the API tell me, and can I salvage the reply?**

A mismatch is rare with Claude structured outputs, the feature that shapes responses to your schema, but it can happen. On models later than Claude 5.5, the API can mark such a response with `stop_reason: "schema_enforcement_failed"`. Don't try to salvage it. Discard the whole response, which means two specific things. Any tool calls it contains should not be executed, however complete they look. The response should also stay out of the conversation history that you send on later turns. Once it is discarded, your own code can send the request again; the request is valid, so a second attempt can succeed.